`--check` is a flag of `build-report.mjs`, the full eval report builder in the claude-api skill. It runs the trace lint, a check on the trace files that the eval runner writes, and does not render the report:

```bash
build-report.mjs <flow> --check
```

Here `<flow>` identifies the eval flow whose traces are being linted.